**Context resets that became dead weight**

Resets that cleared the context window were added to one of Anthropic's long-horizon agents to compensate for a model problem, and they later turned into dead weight in the agent harness. They stopped being useful with Opus 4.5, in which the problem had disappeared. The original trouble came from Sonnet 4.5, which finished its work too early when it sensed that the context limit was getting close. Anthropic's April 2, 2026 article on harness design refers to that behavior as "context anxiety."